The metric panel sits above the Eval table in the claude-api skill's full eval report viewer and should read cleanly with no extra explanation. A metric whose id is cryptic needs a `label`. Display problems of this kind are corrected in `_state.json` or in the `grade` output of the eval runner, and the report is then rebuilt so that the change appears in `report.html`.